A financial analyst moves from a small agency to a large company. At the agency he built spreadsheets right inside Claude. At the new job the option is missing, and he wonders whether something is broken.

The difference is the plan. Claude Sheets, the spreadsheet built into Claude, is available in beta on Pro, Max, Ultra, Team, and Enterprise plans. On Team plans, like the agency's, it is on by default. On Enterprise plans, like his new employer's, it stays off until it is turned on in Organization settings > Artifacts, so he needs to ask an Owner or Primary Owner to enable it.

Once he has access, the work is not metered separately from everything else: what Claude does in Claude Sheets counts toward the plan's usage limits, like the rest of his work with Claude.